Tomás, a data engineer at an online bookshop, has been asked to settle what "active customer" means so that everyone at the company counts the same way. He also wants to check that the agreed meaning gives sensible answers to the questions colleagues really ask.

The Motley AI plugin for Claude lets users set up and curate a semantic layer, the set of shared metric definitions, dimensions and table relationships placed over a connected database. The work has three parts: describing tables, defining metrics such as revenue or active customers, and verifying them against real questions.

One condition applies. Editing semantic definitions requires the editor role, so Tomás needs that role in Motley before he can add or change the definition of active customers.